**Turning Claude's tool request into a Python function call**

A tool request from the Claude API supplies a tool name and a dictionary of inputs, and the developer's code has to turn these into a call to the right function. The Claude Cookbook customer service agent recipe, published April 3, 2024, checks the name against each of its tools with if/elif and reads the argument out of the dictionary, for instance:

```python
if tool_name == "get_customer_info":
    return get_customer_info(tool_input["customer_id"])
```

Further branches pass `tool_input["order_id"]` to `get_order_details` and `cancel_order`. The function containing this routing is `process_tool_call(tool_name, tool_input)`.